**Every Monday we dump a week's worth of product descriptions into Claude's Message Batches API after days of silence. Do I need a warm-up routine first?**

You don't. Ramp limits, which cap how fast an organization's token usage on a model can grow, don't apply to the Message Batches API, so going from idle to a large submission won't trip one. Batches are governed by their own set of rate limits instead. One is a requests per minute (RPM) limit to all API endpoints. Another caps the number of batch requests, meaning the individual parts of a Message Batch, that can be in the processing queue simultaneously. All models share these batch limits, so size your Monday submission against the queue cap for your usage tier.